An apartment-maintenance platform keeps separate agent environments for plumbing and electrical requests in one Google Kubernetes Engine (GKE) cluster. Its developer has wrapped the entire sandbox migration in a `for` loop over both namespaces and asks whether that scope is right.

Only partly. When self-hosted Claude Managed Agents moves from the Agent Sandbox add-on's `v1alpha1` API to `v1beta1`, the steps differ in reach:

| Order | Step | Scope |
| --- | --- | --- |
| 1 | Get GKE to serve both APIs | Cluster |
| 2 | Edit the sandbox values file | Each environment |
| 3 | Switch the sandbox chart | Each environment |
| 4 | Re-store objects as `v1beta1` | One loop covers the whole cluster |
| 5 | Patch `storedVersions` | Once for the cluster |
| 6 | Update owner references | Each environment's namespace |

Step 3 uses each environment's own namespace, Helm release, values files and `--set` options. Step 5 must wait until step 4 is complete.